**A model that works for one colleague and not another**

Yusuf and Anneke use Claude Code through the same company's Google Cloud setup. Anneke's chosen Claude model responds normally, while Yusuf can't use it. Comparing configurations, they notice they point at different locations.

That difference is a likely cause. On Google Cloud's Agent Platform, formerly Vertex AI, Claude model availability varies across specific regions, multi-region locations, and global endpoints. Yusuf has two options. He can switch to a location that supports the model by changing the `CLOUD_ML_REGION` environment variable, which takes `global`, a multi-region value such as `eu` or `us`, or a region such as `us-east5`. Alternatively, he can keep his location and specify a model supported there. If he signed in with the wizard, `/setup-vertex` lets him change the region or model pins.